**Retrospective: the eight-second target that our Claude research agent missed**

*Background.* Our agent answers analysts' questions through several Claude API calls and searches. Analysts act only on the completed answer, so we measured whole-task time, the usual choice for a chat or agent whose user wants the finished result. A streaming chat would normally have been judged on time to first visible output instead. Management asked for eight seconds.

*Limits.* We ran `/claude-api latency-optimize` and accepted both defaults. For cost, that was "No extra cost", which holds total cost per task at or below the current figure. We passed over "Up to double today's cost", which caps the total at twice the current figure, and "No cost limit", which puts latency first whatever a task costs. For quality, the default was "No drop": every change that fits gets tested, and only those scoring at least as well as the current setup on our eval, allowing for normal run-to-run noise, are kept. The other level, "Allow a quality drop", also keeps faster changes with lower scores, such as a smaller model or lower effort might produce.

*Outcome.* The changes that satisfied both limits brought us to about eleven seconds. The report said directly that eight was out of reach under those limits, and it listed what loosening the cost limit would buy and what loosening the quality limit would buy. Entries that our testing budget had covered carried measured numbers, and the remainder were marked as estimates.

*Decision.* Neither limit was relaxed on our behalf, since that choice belongs to the user. The product lead read the list and kept both limits for the quarter.